Priya runs accounts payable at a furniture wholesaler on a Claude Team plan. She wants Claude to operate her computer for a batch of invoice entries, so she starts a task with the "Cowork" option, and the capability isn't there.

The feature she is after is computer use, which is in beta. On Team and Enterprise plans, computer use doesn't work in tasks started with the "Cowork" option. It works in the new Claude experience, the version that combines chat and Claude Cowork, once an owner turns it on. Team and Enterprise organizations get that experience where **Chat and Cowork unified** is turned on.

Priya should ask an owner of her organization to turn on computer use, then start the task in the new experience. Computer use is reaching organizations gradually, so hers may not have it yet.